`computer_20250124` is the computer use tool version that Messages API code replaces when it migrates to Claude Haiku 5.5. Its successor is a toolset, `computer_toolset_20260801`. Amazon Bedrock is the one platform named as having a second choice: `computer_20251124` also works there. Applications that don't use computer use skip this step.

```text
Old:                      computer_20250124
New:                      computer_toolset_20260801
Also on Amazon Bedrock:   computer_20251124
```